**Web domain restrictions for Claude's web tools**

Web domain restrictions are allow lists or block lists of domains, and they decide which sites Claude can reach. They govern two server tools on Claude Platform. One is the web search tool, which lets Claude look up current information. The other is the web fetch tool, which retrieves the full content of web pages and PDF documents located at given URLs.